An online shop owner paid her web designer entirely through PayPal and wonders whether she still has a form to file for him. The tax-season-organizer skill in Anthropic's Small Business plugin does not settle the question itself; it raises it for her accountant in the 1099 prep package.

According to the skill, PayPal and Stripe issue their own 1099-K forms. Any payee paid through either platform is therefore flagged in the table of candidates for a 1099-NEC, the form the skill ties to payments of USD 600 or more for services, with a note that the platform may issue its own 1099-K.

A payment processor note later in the package says the accountant should confirm whether a 1099-NEC is also needed for contractors paid exclusively through those platforms. The closing checklist repeats the point as confirming 1099-K overlap handling.